**Where does a beginner start with the AI School by MakeBox plugin?**

The onboarding component is `school-mentor`. The Claude marketplace listing for AI School by MakeBox says that it onboards a learner to the school and guides them along their personal learning path. It is intended for someone who wants to learn to work with AI, Codex, Claude, agents, MCP, SaaS or automations. The listing has two entries called `school-mentor`: this one, grouped with `lesson-navigator`, `mentor-requests` and `project-starter`, handles onboarding and path guidance, while the other is a patient mentor for guided sessions.